"Is that all of them?" a teammate asks during a code review for a real-estate listing writer built in Rust. The pull request includes a comment naming ten optional add-ons of the `anthropic` crate and calls the list complete.

The list is not complete. The ten names are Cargo features, the optional parts of the Anthropic Rust SDK (in beta): `admin`, `schemars`, `bedrock`, `aws`, `vertex`, `google-cloud`, `foundry`, `opentelemetry-0_33`, `test-util` and `native-tls`. They cover the Admin API, JSON schemas for structured outputs, cloud platform clients, OpenTelemetry spans, a mock client and the system's TLS library. The SDK has further features beyond these, and the docs.rs reference at https://docs.rs/anthropic lists the others.

The comment should point to that reference. Any feature found there is turned on with the usual command:

```bash
cargo add anthropic --features <feature>
```